Model coverage is complete but the worker is your job: that describes self-hosted tool execution for Claude Managed Agents on one of its three platforms. A worker is the process that serves a self-hosted environment's queue of sessions. On Claude Models on Google Cloud (Anthropic managed), where self-hosted sandboxes are in beta for all models, you author that process, and it does its work by calling the Environments Work endpoints.